The polling loop is the pattern that C# code uses to wait on a batch submitted to the Claude Message Batches API. While `batch.ProcessingStatus` is anything other than `"ended"`, the loop pauses for 60 seconds with `Task.Delay`, then replaces `batch` with the result of `Retrieve` from the Anthropic C# SDK. Results are read once the loop exits.

```csharp
while (batch.ProcessingStatus != "ended")
{
    await Task.Delay(TimeSpan.FromSeconds(60));
    batch = await client.Messages.Batches.Retrieve(batch.ID);
}
```